Developers on Ibrahim's backend team copy query results out of a database client and paste them into Claude Code. He has written a small Node program, `server.js`, that exposes the database, and he wants it delivered with the team's plugin.

An MCP server gives Claude tools from an external system. A Claude Code plugin declares one in `.mcp.json` at the plugin root, in the same shape as a project `.mcp.json`:

```json
{
  "mcpServers": {
    "db": {
      "command": "node",
      "args": ["${CLAUDE_PLUGIN_ROOT}/server.js"]
    }
  }
}
```

The `mcpServers` wrapper is optional, so the server name can sit at the top level:

```json
{
  "db": {
    "command": "node",
    "args": ["${CLAUDE_PLUGIN_ROOT}/server.js"]
  }
}
```

A local stdio server like this runs in Claude Code and in a Cowork session that runs on your machine in the Claude Desktop app, but not on claude.ai. Ibrahim loads the plugin and runs `/mcp` to see the server.